The smallest amount of synergies that leaves the acquirer's first-year earnings per share unchanged marks the point where a deal is neither accretive nor dilutive. The measure is tied to Year 1 specifically. The merger-model skill, part of the investment-banking plugin in Anthropic's GitHub repository anthropics/financial-services, calls this threshold breakeven synergies and has it calculated as a step of its own.